Weeks after rollout, an endpoint manager notices that every agency laptop still runs the Claude Code version she originally installed. She had assumed the tool would keep itself current.

The managed settings for Claude for Government (early access for Claude Code) turn off background updates. Before sign-in, on the standard installer or an npm install, `claude doctor` reports auto-updates as disabled by `CLAUDE_CODE_DISABLE_NONESSENTIAL_TRAFFIC`, a variable in the `env` block of those settings. Homebrew, WinGet, and Linux package installs instead report updates as managed by the package manager.

She has two routes. She can distribute new versions through her software deployment tooling, or she can have users update on their own. With the standard installer, they run this in a terminal:

```bash
claude update
```

Users who installed through a package manager update with that package manager. `claude --version` shows the result, and this setup requires Claude Code 2.1.336 or later.